Elliot, a site reliability engineer, is fine-tuning colors for Claude Code in his text editor. After each tweak to the JSON file he quits Claude Code and launches it again to see the result, interrupting his work every time.

Those restarts are unnecessary. Claude Code watches the `~/.claude/themes/` directory, where custom theme files are kept, and reloads when a file there is added or changed. An edit that Elliot saves in his editor applies to the session that is already running, so he can leave Claude Code open, adjust a color value, save, and look.

There is one exception worth knowing. If the first theme file that he creates doesn't show up in the `/theme` list, he should restart Claude Code once.